Consider a C# codebase whose chat features are already written around Microsoft.Extensions.AI, and whose owners now want Claude to answer. Anthropic's official C# SDK for the Claude API covers this case. If the application also relies on functions being called during a chat, function invocation is part of what the SDK supports there. The feature to look for is the SDK's `IChatClient` integration.